"Can you get me a file of what's happened in our Claude organization? I just want to open it in a spreadsheet." The request comes from the founder of a small animation studio, and the studio's only developer starts sketching a script.

No script is needed for a single download. claude.ai has an audit log export that produces a CSV of organization events. It sits on the Data and privacy page under **Organization settings**, and owners and primary owners can use it. If the founder holds one of those roles, she can download the file herself.

The export is its own feature, separate from the Compliance API, which is the programmatic route to Claude activity. The export has a capped lookback window, comes only as CSV, and contains no chat, file, or project content.